**Where to subscribe to video in the Zoom Video SDK for Windows**

Subscribing to a participant's video should not be done when that participant joins, so `onUserJoin` is the wrong place for it, according to the Zoom plugin's Windows delegate reference. The right place is the video status callback of `IZoomVideoSDKDelegate`, which receives a video helper and a user list: `onUserVideoStatusChanged(IZoomVideoSDKVideoHelper* helper, IVideoSDKVector<IZoomVideoSDKUser*>* userList)`. To learn that a subscription attempt failed, and for which reason and user, an app implements this callback:

```cpp
void onVideoCanvasSubscribeFail(ZoomVideoSDKSubscribeFailReason reason,
                                IZoomVideoSDKUser* user, void* handle) override {
    // Called when video subscription fails
}
```